A security administrator disabled her organization's own encryption key during maintenance, and minutes later a colleague reported that Artifact downloads had begun to fail.

For organizations with customer-managed encryption keys, the Compliance API's Download Code Artifact Content endpoint (`GET /v1/compliance/apps/code/artifacts/{artifact_id}/content`) has two specific errors. A `400` whose `error.details.error_code` is `cmek_key_disabled` means the key can't be used, for example because it is disabled or revoked. That matches her situation, and the colleague should retry once the key can be used again.

The second error is a `422` with `cmek_org_unsupported`. It means the organization uses customer-managed encryption keys and the export can't be served for it right now. The response to that one is to try again later and to contact Anthropic support if it continues.